# Where the Claude Security plugin sits in a layered defense

Defense in depth means checking code at several stages, so that a flaw missed by one tool can be caught by another. The Claude Security plugin for Claude Code is the deep-scan layer of such a stack. Its neighbors are the security guidance plugin, Code Review, the managed Claude Security product, and the static analysis and dependency scanners that a team already runs.

The earliest stage is the coding session itself. The security guidance plugin covers common vulnerabilities in the code that Claude writes, and those issues are fixed in the same session in which they appear.

The Claude Security plugin works on demand. A developer points it at a whole repository or at a diff, such as a branch's changes, a pull request's changes, or a single commit, and several Claude agents scan that code. The results are independently reviewed findings and patches, which the developer reviews and applies. Scan only code that you own or have permission to test.

At the pull request, Code Review performs a multi-agent review with the full codebase as context. It looks at correctness as well as security, and it is available on Team and Enterprise plans.

Continuous integration (CI) remains the home of a team's existing scanners. Static analysis and dependency scanners supply language-specific rules, supply-chain checks, and policy enforcement.

Two further layers complete the stack. The Claude Security plugin's GitHub Actions job brings the deep scan to a pull request's changes, and the managed Claude Security product, on the Enterprise plan, provides hosted scanning that monitors connected repositories.